**What do companies actually use RAG for?**

*My manager keeps saying we should "do RAG with Claude," and I'd like concrete examples before I agree to anything.*

Retrieval Augmented Generation (RAG) lets Claude use a company's own knowledge bases or support documents when it answers. The Claude Cookbook RAG guide, published July 2, 2024, said that enterprises were increasingly building RAG applications to improve workflows, and it named three kinds: customer support, Q&A over internal company documents, and financial and legal analysis. The guide presented those as examples and added that there are many more. If your team's work involves answering questions from a body of company-specific documents, it resembles the cases on that list.